An enterprise modernizing its legacy code already has CI/CD pipelines that build and ship software, version control systems that track changes, and established development workflows. Anthropic says its modernization tool fits into all three while ensuring security and compliance at an enterprise grade. That tool is Claude Code, and Anthropic lists this fit under the heading "Made for enterprise."